**How to keep a multi-step flow in order in Claude Commerce Agents**

Certain commerce flows are meaningful only in sequence: identity is verified, eligibility is checked, and then something is submitted; or seats are held and then confirmed. In Anthropic's anthropics/commerce-agents repository, enforcing that sequence is the job of the backend, the code that connects the agent to the business's systems. The executor, which returns tool results to the model, reports any break in the order.

1. **Store the flow's state in the backend,** with the session as the key.
2. **Define your own exception class** and raise it whenever a call shows up ahead of the step it depends on, for example a confirmation with no seats held.
3. **Map that class in an executor subclass** through `domain_error`. The tool result then names the missing step and does not look like a system failure, which lets the model tell the customer what has to happen first.
4. **Build an idempotency key** for any write that your platform deduplicates. Derive it from two inputs: the session id and a hash of the cart lines.
5. **Report steps finished outside the chat.** If the customer completes a payment page or enters a verification code, the host queues an app event on the session, and the following turn reads it.

For a running model of this pattern, read the repository's entertainment example. Its ticketing engine enforces three rules this way, namely hold limits, expiry and ownership, and the example's executor subclass passes the engine's messages along to the model.